`allowed_callers` on the Claude API web search tool has a default that depends on the tool version. On `web_search_20260209` and later, it defaults to `["code_execution_20260120"]` instead of `["direct"]`, so searches run from code execution. That mode is dynamic filtering, in which Claude writes code that filters results before they reach the context window; it is available with Claude 4.6 and later models and Claude Mythos Preview. Setting the field to `["direct"]` makes Claude call web search itself.

```json
{"type": "web_search_20260318", "name": "web_search", "allowed_callers": ["direct"]}
```